**Merchant agent in anthropics/commerce-agents: what can it render out of the box?**

The merchant agent has four built-in presentation components, which are tools the model calls to have a card rendered by the host frontend. They are `present_metrics`, `present_digest`, `present_change_preview`, and `present_suggestions`, and they are defined in `merchant_agent/enrichment.py` (in the reference repo, `merchant-agent/core/merchant_agent/enrichment.py`). The list is shorter than the shopping agent's, which has eight. One name appears in both roles: `present_suggestions`, the tool that carries a turn's suggestion chips, up to four of them.